An engineering manager, Tobias, hears from one of his developers that Claude Code can turn session output into a web page that colleagues open by link. Before he tells the whole group to start doing that, he wants to know whether their subscription covers it.

The feature is Claude Code artifacts: live, interactive pages that Claude Code publishes to a private URL on claude.ai. Five plans include them: Pro, Max, Ultra, Team, and Enterprise. Tobias should confirm that his people are on one of those. Being on a listed plan is not the full test, because additional availability requirements also apply. A practical sign that something is missing: if Claude replies that it can't publish, or writes a local HTML file and gives no link, artifacts aren't enabled for that session and the availability requirements need checking.